A podcast network's developer generated certificates as her own user, started the containers that link an episode-archive MCP server to Claude, and found that the proxy could not open its private key. The file is plainly there in `data/`.

File permissions are the cause. In the manual Docker Compose install of MCP tunnels on Claude Platform (research preview), the flow without programmatic access, `data/tls.key` is created on the host with `openssl` and is host-owned. The `mcp-proxy` container sees it through the bind mount `./data:/data:ro` while running as the non-root UID 65532. Without the world-read bit, that user cannot open a host-owned file. The install therefore ends its certificate step with this command, run in `mcp-tunnel/`:

```bash
chmod 644 data/tls.key
```

Mode 644 adds the read permission, so the proxy can load the key that its config names as `/data/tls.key`.